**The Servers and Protocol tabs in the MCP Inspector web client**

Servers and Protocol are the two tabs that the MCP Inspector web client always shows; the other tabs depend on the connected Model Context Protocol server. Servers holds the server list, where a user adds, edits, imports and connects servers and opens per-server settings. Protocol displays the JSON-RPC transcript, made up of the requests, responses and notifications exchanged.